**Decision guide: gaps and dead ends in the `search-discovery` skill**

The file `shopping-agent/skills/search-discovery/SKILL.md` in Anthropic's `anthropics/commerce-agents` repository tells the shopping agent, which serves a business's customers, what to do when information or stock is missing.

**Does the skill apply at all?** If a single search for the thing the customer named answers the request, it is not needed. It applies when a described need has to become a shortlist and a pick: a request with several constraints, a gift, a choice among candidates already in view, or a search that returned nothing or returned sold-out items.

**Is a fact missing from the request?**
- If the search can still run, run it. An absent budget, size or recipient affects how narrow the shortlist is, and the agent asks about it in its text.
- If the search cannot run, ask first, and ask only that question. The skill's example is a stay with no dates.

**Is the item for someone else?**
- Look for the recipient's age and interests, and for the budget, in the request, in the profile provided, or in a recall result (a saved fact retrieved for the agent) about that same recipient.
- Ignore anything saved about another person, because it does not carry over.
- If none of those three says who the recipient is, there are two routes: ask the one question, or show a varied set while saying that the recipient's tastes are unknown.

**Is an item something the store cannot supply right now?** Show it as unavailable. Anything offered in its place is introduced as a stand-in.